**Credentials for the `websearch` server**

`websearch` is the built-in web search MCP server in Claude Desktop on third-party (3P) deployments, searching through Brave, Tavily, Exa, or a search endpoint that the organization hosts. Unlike the built-in Microsoft 365 and GitHub servers, it has no user sign-in. The administrator supplies the search key instead, using a helper script.